**Q: Rotation order for Claude Enterprise MCP tunnel credentials: revoke then deploy, or deploy then revoke?**

Deploy, then revoke. A tunnel isn't limited to a single connect token or a single certificate authority (CA). It can hold more than one of each, so the old and new credentials can exist side by side while you switch.

1. Deploy the new connect token or CA.
2. Have an Owner or Primary Owner open the tunnel's page from **Organization settings > Tunnels** in claude.ai.
3. The Owner chooses **Revoke** in the three-dot menu of the old token or CA.

Finish the rotation before the old credential's expiry date, because requests through the tunnel fail once the tunnel stack's connect token or CA has expired.